**Naming files so that a directory sync finds them**

To have a Claude Managed Agents file recognized from its name alone, put the resource kind first. `environment_staging.yaml` works, and swapping the words to `staging-environment.yaml` loses the match. This holds for names that equal or begin with `agent`, `environment`, `memory_store` or `deployment`. A vault cannot be declared this way, so either keep its file in `vaults/` or add `type: vault` to it. The rule comes from `ant apply`, the file sync command in the Anthropic CLI (2.18.0 or later).